A test for a parcel-locker help bot expects exactly one request when the fake server answers with a 503. The log shows three, spaced further apart each time, and the developer searches the codebase for a loop that is not there.

The repeats come from the Anthropic Python SDK. It retries by itself with exponential backoff, meaning growing waits between attempts, and allows 2 retries by default. The triggers are connection errors and the status codes 408, 409, 429 and anything from 500 up, which includes 503.

To get no automatic retries, the code sets `max_retries=0` on the Claude API client:

```python
import anthropic

client = anthropic.Anthropic(max_retries=0)
```

The setting is also accepted per call, through `client.with_options(max_retries=0)`, which leaves the client's own value in place.